A patent attorney editing a Claude for Legal plugin tries an infringement question about a patent whose number begins with D. The answer comes out right, but only because the model stepped outside the written workflow, which was built for utility patents. The contributing guide in anthropics/claude-for-legal uses this case as an example of what to fix. A D-prefix marks a design patent, and the guide says such a question should not pass an infringement triage only because the "Scaffolding, not blinders" guardrail, one of the shared protections in the plugin's `CLAUDE.md`, lets the model override the utility-patent workflow. The skill should branch on the D-prefix itself and route to the ordinary-observer test. She therefore writes that branch into the skill's `SKILL.md`, its step-by-step instructions, so a correct route does not depend on a guardrail firing.